Knowing which function is slow differs from knowing why it is slow, and a profiler answers only the first question. Running one against production adds a further constraint, because sampling has to be done carefully or performance degrades even more. Both points are Anthropic's, made in the claude.com article "Optimize code performance quickly," dated October 6, 2025, where it reviews traditional optimization methods.